**Displaying HTML that the model produced**

Some eval cases produce HTML as their output, and a custom page in the `claude-api` skill's eval and hillclimb tooling may need to display it rendered while the page itself stays inert. Escape that HTML exactly as the page escapes every other attribute value, and set it as the `srcdoc` of an `<iframe>`. Give the frame a `sandbox` attribute with zero `allow-` flags. No other method of showing model-written HTML is used.

```html
<iframe sandbox="" srcdoc="&lt;p class=&quot;x&quot;&gt;Hello&lt;/p&gt;"></iframe>
```